Plugins for Claude Cowork bundle a user's tools, knowledge and workflows into a single install, so that, in Anthropic's words, "Claude shows up as a specialist from day one." A plugin draws on three kinds of component. Skills supply domain knowledge and best practices. Tools connect Claude to the software the user already relies on. Sub-agents are specialized agents that handle specific tasks end-to-end.